A default fast mode rate limit exists for some Claude models on the Claude API, on the usage tiers that qualify. For those models, an organization doesn't need to request access to fast mode, the option selected with `speed: "fast"`. The default isn't offered for every model or tier. For Claude Opus 5, fast mode is in research preview.